An events coordinator asks Claude in Cowork to set up a recurring job that gathers the week's registrations every Monday morning. She won't be at her desk then, and she wonders whether the run will sit waiting for her permission before each step.

Claude Desktop v2.19675.0 (2026-10-01) changed this for scheduled tasks that Claude creates for a user in Cowork. They now use the "Automatically approve" mode by default, so their runs use tools without asking first and pause only when something looks unsafe. Two conditions apply. Her organization has to allow that mode, and the change did not apply in third-party deployments where tasks run on the user's computer. If her organization allows it and she isn't in such a deployment, the Monday run proceeds without her unless something looks unsafe.